Asked to draft a changelog, an agent whose mounted GitHub repository contains a matching skill reads the skill's instructions and whatever helper scripts or resource files come bundled with it. It can make that match because Claude Managed Agents (beta) has already shown it a name, a description and a sandbox path for each skill found under `.claude/skills` at session start. The instruction file read at that point is `SKILL.md`. This route for loading skills works on cloud sandboxes and is unavailable on self-hosted ones.